How long a credential lasts, and what upper bounds apply, are two questions that come up when planning an MCP tunnel in Claude Enterprise. Both have defined answers, because tunnel credentials come with set lifetimes and the tunnel feature has maximums. A team scheduling token and certificate renewals, or checking a planned deployment against the maximums, finds these values under the reference topic called Limits and credentials.